To find out who belongs to a particular RBAC Group, a Claude Enterprise organization sends a GET request to the path below, replacing `{rbac_group_id}` with the group's ID.

```
/v1/organizations/rbac_groups/{rbac_group_id}/members
```

This Claude API operation is named List RBAC Group Members. An organization that is not on Claude Enterprise has no access to it, because the whole RBAC Groups API is restricted to Claude Enterprise organizations.